New information that arrives mid-session, such as an updated shopping cart, is cheapest for the Claude API prompt cache when it lands after the existing history. Caching is a prefix match, so the turns before the insertion point stay cached. Two vehicles exist. Text in a user message serves models and platforms without mid-conversation system messages; Claude Sonnet 5 is one such model. Where support exists, as on Claude Opus 5.5 (platform permitting), the vehicle is a `role: "system"` entry appended to `messages`, which cannot be the first message.